The ap-processor skill in Anthropic's Small Business plugin ranks duplicate payment as "the most expensive thing that goes wrong in AP," where AP means accounts payable. The skill adds that the failure is quiet, since a vendor rarely calls to say it was overpaid. Its bad example runs in three steps: stage the emailed PDF as a bill, later stage the statement line for that invoice as a second bill because the reference differs, then pay both.